The conversation is alive and well, with every message in place, yet the price-comparison table that came out of it won't download into a catering company's quote builder. The developer has ruled out a deleted chat and needs another way to check the ID he saved.

The Claude Compliance API provides that check in the chat itself. Messages returned by its Get chat messages call carry a `generated_files` array for tool-generated files and an `artifacts` array. When a generated file or artifact ID returns 404 `not_found_error` and its chat isn't deleted, confirm the ID against those arrays on the chat's messages.

A file that is no longer listed there might have been deleted on its own. This step applies only to a chat that isn't deleted: if `deleted_at` is populated, the content is gone.